A pub-quiz app runs its hint feature on `claude-haiku-4-5-20251001`. The developer wants hints to draw on a hosted question-bank tool server, but the sample code she found uses `claude-opus-5-6`, and she suspects she must change model families to get access.

She can stay where she is. The MCP connector, the beta Messages API feature that connects to remote Model Context Protocol (MCP) servers without a client, is not limited to Opus and Sonnet models. It also supports these:

- Haiku: `claude-haiku-5-5`, `claude-haiku-4-5-20251001`
- Fable: `claude-fable-5-2`, `claude-fable-5-1`, `claude-fable-5`
- Mythos: `claude-mythos-5-2`, `claude-mythos-5-1`, `claude-mythos-5`, `claude-mythos-preview`

Her current ID appears in the Haiku row, so she keeps it as the `model` value in the Python SDK's `client.beta.messages.create` call. She then adds the question-bank server to `mcp_servers` and a matching `mcp_toolset` to `tools`.